Decisions made on real-time data instead of last week's reports, more consistent service on every channel, and avoidance of the out-of-stock frustrations that send customers to rivals are among the traits Anthropic attributes to one kind of retailer. It adds two more: the ability to spot trends ahead of competitors, raising the odds that the right products reach the right stores weeks earlier, and shopping so personalized that it resembles having a personal stylist even in the mass market. Anthropic's Enterprise AI Transformation Guide for Retail calls these companies AI-first retailers.